Film subtitlers use an agent that was saved with `effort` set to `xhigh`. A job screen lets them choose Claude Opus 5.5 for an individual film, and the developer's code passes only the model ID. He assumes that the saved level follows along.

It does not. In Claude Managed Agents (beta), overriding `model` for a single session drops the agent's configured `effort`. A `model` override without `effort` runs at the default effort level of the model named in the override, here Claude Opus 5.5. An `effort` supplied in the override becomes that session's level, so the fix is to repeat it in the `agent` value sent to `client.beta.sessions.create`:

```python
agent={
    "type": "agent_with_overrides",
    "id": "agent_abc123",
    "model": {"id": "claude-opus-5-5", "effort": "xhigh"},
}
```

The override applies to this session only. He could also give a different level there: `low`, `medium`, `high` or `max`.